The address `mcp.makebox.ai` is where one Claude marketplace plugin for GoHighLevel calendars makes its connection. A user checking which host the plugin connects to before adding it to Claude will find that address in the listing. The component that connects there is called Makebox Ghl, and it comes as part of Appointment Booking for GoHighLevel.